# Turning a question about spend into a query

Three choices define a request to the Usage and Cost Analytics API, the beta interface to an organization's historical Claude usage: the endpoint, the breakdown and the arrangement of results. For a Claude Console organization, the data resembles what the Console's Usage and Cost pages display.

**First, dollars or counts?** Ask `GET /v1/organizations/analytics/cost` for USD. Ask `GET /v1/organizations/analytics/usage` for tokens and requests. Either call needs `anthropic-version` and `anthropic-beta: analytics-usage-cost-2026-08-24` among its headers.

**Second, broken down by what?** Spend can be traced to a model, a service tier, a workspace, an API key, or the user or service account that sent the request. On a usage row the breakdown shows up in `group`, whose fields are `product`, `model`, `context_window`, `inference_geo`, `speed`, `slack_channel_id`, `claude_tag_category`, `claude_tag_user_id`, `rbac_group_id`, `workspace_id`, `service_tier`, `user_profile_id`, `agent_id`, `environment_id`, `deployment_id`, `session_id`, `actor`, `actor_type` and `api_key_id`. A query with `group_by=["model"]` fills only `model`, for example with `claude-sonnet-5`, and leaves every other field `null`.

**Third, ranked or over time?**

| Question | Endpoint | Arrangement |
| --- | --- | --- |
| Which API keys spend the most this month? | cost | Ranked by cost |
| Which model consumes the most tokens? | usage | Ranked by tokens |
| Which workspace sends the most requests? | usage | Ranked by requests |
| How does daily spend look for a finance report? | cost | Daily buckets |
| How does traffic move on a dashboard? | usage | Hourly or per-minute buckets |